**Got a call booked with our Anthropic account team about EFS on Agent Platform. Beyond access and the setup guide, what should be on the agenda?**

Add four topics: storage, keys, Transcripts and Safety Cases. Anthropic's other pages on Enterprise Frontier Safeguards (EFS) describe the Claude Console, so a customer using the EFS beta on Google Cloud's Agent Platform should put questions on those subjects to the account team. Before getting to them, tell the team whether data retention or data sharing is on for any Claude model in your projects, since they need to hear that first. You can also go over the setup guide's list of endpoints and models, because EFS covers only what it lists.